**How launch code learns which files a session needs**

One sandbox launcher may serve many Claude Managed Agents (beta) sessions, each needing different inputs: one wants an object from S3, and the next wants a repository at a specific commit. The launcher finds out by reading references that the developer saved on the session, such as the S3 path or the commit SHA, and then it stages those files in the self-hosted sandbox. The place to save such references is the session's `metadata` field, which C# and Go code writes as `Metadata`.